Lucia is packaging a Claude Code plugin that includes a hook and an MCP server. She wrote some file locations as bare folder names and others as full paths from her own laptop, and she isn't sure which form other people's installs need.

Two rules apply, depending on where the path appears. Component paths should begin with `./`, and `claude plugin validate` reports any that don't. Inside hook commands and MCP server configs, the plugin should refer to its own files as `${CLAUDE_PLUGIN_ROOT}/...`, with the rest of the path following that variable.

So she adds `./` to each component path, rewrites the file references in her hook command and server config to start with `${CLAUDE_PLUGIN_ROOT}/`, and runs `claude plugin validate --strict ./your-plugin` again (dropping `--strict` if she omits `version`) until it prints `✔ Validation passed`.